An application that stays on an older Sonnet can still have 128K max output tokens and a context window of 1M. When such an application enables thinking, adaptive is the mode that Anthropic recommends. One previous-generation model that fits this description is Claude Sonnet 4.6, which predates the Sonnet 5 models.